**From silent truncation to an explicit error for memory writes**

Silent truncation was once the outcome when a memory write in Claude Code pushed the memory index past its read limit. Version 2.1.210 replaced it with an explicit error. In version 2.1.211, frontmatter and HTML comments stopped counting toward the over-limit warning, which now measures just the content that is loaded. The index governed by both changes is the file named MEMORY.md.